**Matching the organization on two MDM-managed devices**

When chats, tasks, Code sessions, or projects are missing from Claude Desktop on third-party (3P) after an administrator copies them to a new MDM-managed device, the managed configurations of both devices need a side-by-side look. They should agree on the organization, either by carrying an identical value or by both omitting the setting. The setting to compare is `deploymentOrganizationUuid`. Devices configured through the Enterprise Admin Console use a different check, which relies on the organization shown in the account menu.